Mei keeps the agent API of a golf-course tee-time planner closed to most of her Kubernetes cluster, and she intends to keep it that way after adding an outbound proxy. Her draft policy admits only the load balancer.

That draft is too narrow. On self-hosted Claude Managed Agents, installing the egress gateway (`cma-egress`) adds a policy that opens port 8400, the API's port, to every source. Setting `egressGateway.ownAPIPortPolicy: true` in `cma-server-values.yaml` preserves her own limit, but her policies then have to allow all three of these on port 8400:

* Her clients or load balancer
* The sandboxes and the dispatcher, which are in the `cma` namespace
* Pods in the `cma-server` namespace that carry the label `anthropic.com/role: environment`

Mei has covered the first and needs rules for the other two. With this setting, a Prometheus scraper on port 9464 also has to be allowed in her own policies.